The FTC "click to cancel" rule appears in the claude-for-legal product-legal currency watch, a plugin file last verified on 2026-05-10, as the entry for dark patterns and negative options. The file gives no status for the rule and says to verify where it currently stands. Under the same heading, "FTC §5 and dark patterns", it notes that the endorsement guides were updated in 2023 and associates them with influencer disclosure, fake reviews and testimonials.